**Claude Sonnet 5.6 with browser use on Bedrock?**

*I assumed Amazon Bedrock mirrors the Claude API for the browser tool, so I picked Sonnet 5.6. Will that work?*

Not on Amazon Bedrock's Messages API listing, which is shorter than the Claude API's. There, the browser use tool (`browser_toolset_20260801`) is available on ten models: Claude Fable 5.1, Mythos 5.1, Fable 5, Mythos 5, Opus 5.5, Opus 5, Opus 4.8, Sonnet 5.5, Sonnet 5 and Haiku 5.5. Four models supported on the Claude API are missing: Claude Fable 5.2, Mythos 5.2, Opus 5.6 and Sonnet 5.6. Sonnet 5.5 or Sonnet 5 would keep you in the same family. Amazon Bedrock (bedrock-runtime) is a separate platform entry with a different list, and that one does include Claude Sonnet 5.6.